A change to Claude's available tools takes effect at the spot in the Messages API conversation where it is written and continues from there. That spot is a message with `role` `"system"`, whose `content` array carries the change, optionally together with `text` blocks. Two constraints limit the position: it cannot come directly after a paused turn, and the normal placement rules for mid-conversation system messages apply. The blocks that express the change are `tool_addition` and `tool_removal`, both in beta behind `inline-tools-2026-09-15` or `mid-conversation-tool-changes-2026-07-01`.